**Q: What worries me most in review is generated code that executes fine and quietly returns the wrong result. Did JetBrains say anything about that for Claude Fable 5?**

It did. JetBrains CTO Vladislav Tankov said in Anthropic's August 13, 2026 interview that Claude Fable 5's answers were more trustworthy in JetBrains's evaluations: when its code ran, it passed JetBrains's tests far more often than either Opus model it was compared with. He gave no percentage for this measure. Tankov shared the concern in the question, explaining that the result matters because "code that runs but produces wrong answers is the most expensive kind of failure to catch."